# Decision guide: when a Tres Finance commit does not go to plan

The `tres-data-collection-commit` skill in the TRES Finance plugin for Claude Code starts commits, the jobs that pull on-chain wallet data into Tres Finance, by running the GraphQL mutation `triggerCommit`. These are the branches for the cases where something gets in the way.

**If the `get_viewer` authentication check fails,** Claude tells the user that the TRES MCP is not connected and stops.

**If the `internalAccount` query returns `totalCount: 0`,** no wallets have been onboarded and there is nothing to collect. Claude directs the user to the `tres-wallets-upload` skill and goes no further.

**If a variable key is written in snake_case,** the TRES GraphQL API will reject it. Keys have to be camelCase, for example `balancesOnly` and `internalAccountIds`.

**If the mutation comes back with `status == false`,** Claude handles it as a failure. It shows the returned `message` word for word and offers three ways forward:

- re-run the commit,
- check the wallet configuration,
- contact support if the error is opaque.

**If the user hesitates to re-run for fear of double entries,** the skill's note on idempotency applies. Running a commit again on the same wallet is safe, since Tres deduplicates transactions by their on-chain identifier.

**If the user wants to cancel a commit that is already running,** the request falls outside what this skill does. Claude mentions that `killCommits` exists and offers to hand the matter off to another skill or to the TRES UI.